Diligence is the competency in the AI Fluency Framework that ensures responsible AI collaboration. It covers three things in work done with AI: accountability, transparency, and responsibility. The Claude Academy course "AI Fluency: Framework and Foundations" presents Diligence as one of the framework's four core competencies, known as the 4Ds, together with Delegation, Description, and Discernment.